**Message threads and fallback credit**

Message threads change how fallback credit (beta) works on the Claude API. A refused request in a thread returns a single-use token. To redeem it, the retry must be a request that creates a thread or uses none, and it must send the whole conversation with the `system` and `tools` in effect. A continue request can't redeem the token. A failure such as a timeout can use up the token without saying so.